**Reading self-hosted Managed Agents queue numbers in Python**

*Could someone show me a minimal Python snippet that tells me how busy my self-hosted Claude Managed Agents environment is? I'd also like to know what comes back.*

Pass the environment ID to `work.stats` in the Anthropic Python SDK. Managed Agents is in beta, and the method sits under `client.beta`:

```python
import os

import anthropic

client = anthropic.Anthropic()

stats = client.beta.environments.work.stats(os.environ["ANTHROPIC_ENVIRONMENT_ID"])
print(f"depth={stats.depth} pending={stats.pending}")
```

The result has type `work_queue_stats` and four fields: `depth`, `pending`, `oldest_queued_at` and `workers_polling`. An empty queue with no recently polling workers looks like this in JSON:

```json
{
  "type": "work_queue_stats",
  "depth": 0,
  "pending": 0,
  "oldest_queued_at": null,
  "workers_polling": 0
}
```

Run the script off the worker host with your organization API key.